**`SDKUserMessageReplay` events for queued commands**

`SDKUserMessageReplay` is the event type that the Claude Code SDK uses, as of Claude Code 2.1.19, to replay `queued_command` attachment messages. The replay is conditional: it takes place when `replayUserMessages` is enabled. The Claude Code changelog lists the addition under version 2.1.19 with the `[SDK]` label.